A stargazing Q&A app on Claude Opus 5.5 relies on server-side tools, and some answers stop with `pause_turn` before finishing. Each question comes with a one-turn note giving the viewer's hemisphere. The developer wonders whether the note must be added again when the paused answer resumes.

It need not be. The note is a turn-scoped system message in the Messages API, set with `clear_at: "next_user_message"` under the beta header `mid-conversation-system-clear-at-2026-08-21`. Only a later `role: "user"` message clears it; assistant turns never do. Continuing a turn paused with `pause_turn` adds no user message, and neither does a server-side tool loop, so the text still reaches the model on that continuation.

Client-side tools work differently. A user message holding only `tool_result` blocks counts as a user message and clears the note, so there it has to be appended again after each one.